**File upload or manual entry: two ways to give on-chain wallets to Tres**

In the on-chain flow of tres-wallets-upload, a skill in the TRES Finance plugin for Claude Code, Step OC-1 has Claude ask through `ask_user_input_v0` how the user wants to add wallets. The single-select choices are "Upload a file (CSV or Excel)" and "Enter manually in a table". Claude waits for the answer and then follows the matching option in Step OC-2.

| | Option A: file upload | Option B: manual entry |
|---|---|---|
| Where the data comes from | A CSV or Excel file in `/mnt/user-data/uploads/` | Plain text pasted by the user, one wallet per line |
| How Claude reads it | pandas or openpyxl | Parses each line |
| Required fields | `name`, `address` (or `identifier`), `network` (or `platform`) | Name, Address, Network |
| Optional fields | `tags`, `description` | Tags |
| Tolerance | Headers matched case-insensitively, spaces stripped, aliases accepted | Uncertain network names fuzzy-matched to a `ParentPlatform` value |
| Next step named | OC-3 | OC-4 |

Option A also applies when the user simply uploads a CSV or Excel file directly. Despite the wording of its menu label, Option B explicitly tells Claude not to render an HTML widget. It asks for lines shaped like this:

```
Name | Address | Network | Tags (optional)
```

Either route produces a list of wallet dicts. `ParentPlatform` is the enum in the TRES MCP schema that lists valid platforms. Step OC-3 says its values must always be fetched live with `introspect("ParentPlatform")` and never hardcoded, because that list fills the network dropdown and is what validation checks against.